# Reply to a colleague whose S3 attach was refused

You wrote that our new Amazon S3 bucket for Enterprise Frontier Safeguards (beta) activated last week, that no workspace has used it yet, and that today's Admin API attach request was refused. You also mentioned that the bucket's default encryption key was swapped on Monday. That swap explains the refusal. Anthropic checks such a bucket again at the moment of attaching it to a workspace, and a default key that changed after activation makes Anthropic refuse the attach.

To keep the new key, we first need to know where the IAM roles came from.

If they came from Anthropic's CloudFormation template or Terraform file, they were configured for one key, and neither file has a supported route to another.

If the roles have fixed names like `anthropic-efs-ingest`, please don't register this bucket a second time. Create a new bucket with the setup file.

If we built the roles with our own tooling, there is a five-step procedure, and its order matters:

1. Delete the External Storage, meaning our current registration of this bucket.
2. Give all roles other than `media-erasure` use of the new key, including where the write conditions of `transcripts` and `review` name it.
3. Allow Amazon S3 to call `kms:GenerateDataKey` in the new key's policy.
4. Make the new key, given by its key ARN, the bucket's default encryption. It must meet the bucket key requirements for setups built with our own tooling.
5. Register the bucket again and activate it.

Send me the role names and I'll tell you which case we're in.